A `max_tokens: 0` keep-alive is a Claude API request sent during a pause to keep a prompt cache entry warm. For pauses well short of an hour, it can cost less than switching to the 1-hour cache duration, which writes at 2x base input price instead of the default duration's 1.25x. Cache-read prices differ by model, and the keep-alive's advantage is larger on models whose cache reads are cheapest.